# How to dictate your first prompt in Claude Code with hold mode

These steps assume the Claude Code CLI, a Claude.ai account, and a local microphone. Hold mode is push-to-talk and is the default.

1. **Turn dictation on.** Run `/voice`, or `/voice hold` to choose the mode explicitly. Claude Code checks the microphone, and macOS asks for microphone permission for your terminal if you never granted it.

```
/voice
Turned on voice mode (hold). Hold space to record. Dictation language: en (/config to change).
```

2. **Look at the footer.** During your first three sessions with dictation enabled, an empty prompt shows `hold space to speak`. The hint follows your `voice:pushToTalk` binding, reads the same in tap mode, and is absent if you configured a custom status line.

3. **Hold `Space`.** Claude Code recognizes a hold from rapid key-repeat events, so `keep holding…` appears during a short warmup, followed by `listening…`. The characters typed during warmup are removed for you. One tap of `Space` still types a space.

4. **Speak.** Text appears dimmed until it is finalized. The cursor turns into a bar that tracks microphone level, unless `prefersReducedMotion` is on.

5. **Release.** The transcript lands at the cursor position, with the cursor after it. Hold again to append, or move the cursor first to insert elsewhere.

Dictation stays enabled across sessions. A bare `/voice` toggles it and keeps the mode, `/voice tap` switches to tap-to-start, tap-to-send recording, and `/voice off` disables it. You can also skip the command and edit your user settings file:

```json
{
  "voice": {
    "enabled": true,
    "mode": "tap"
  }
}
```